Claude for Law School Clinics, Anthropic's plugin for supervised student legal work, has two user roles. The supervising professor runs `/cold-start-interview` once to configure the clinic context, and runs `/supervisor-review-queue` if formal review is enabled. Students begin the semester with `/ramp` and then use `/client-intake`, `/draft`, `/memo`, `/research-start`, `/status` and `/client-letter`. What students receive from these commands are starting points, never final work product.